**Comparison: software and content work with Claude at Super Teacher**

According to Super Teacher founder Tim Novikoff, an AI tutor requires two key components: "building a platform for automated instruction at scale, and developing educational content for that platform." Super Teacher, which provides AI tutoring for elementary schools, uses Claude in two distinct ways, one for software and one for content. The table draws on Anthropic's case study of the company.

| | Software development | Content creation |
|---|---|---|
| What Claude produces | Initial code for educational games and interactive components | First drafts of lessons |
| Who takes over | Human engineers | Experienced teachers |
| What they do with it | Review the code before deployment | Transform drafts into engaging learning experiences |
| What staff can focus on, per Novikoff | High-level development | Adding vibrant graphics, music, sound effects and age-appropriate humor |

On the software side, Novikoff recounted the case of an engineer who needed a spelling game similar to one he had built years before. He described it to Claude instead of spending weeks coding from scratch, and the game was 80% complete within hours.

On the content side, the creators are former elementary school teachers, and Novikoff said Claude frees them from routine tasks so that they can enhance AI-generated material. The case study reports that Super Teacher, with Claude's help, created and maintains over 1,000 lessons while adhering to strict safety standards. Those lessons span dozens of subjects from pre-K to 5th grade.